**Q: Am I right that the Xweather API & Maps plugin only writes out Weather API request URLs, and doesn't run them or do much else?**

No, its job is wider than that. According to its Claude marketplace listing, the Xweather API & Maps plugin is used both to build Xweather Weather API request URLs and to run them. The listing also describes map output, namely generating static map images and generating tile URLs. A further use is setting up push data delivery. Building a request URL is therefore one task among several: the plugin runs those Weather API requests, produces static images and tile URLs for maps, and handles the setup for having data delivered by push.